**Claude asked for a screenshot and nothing happened**

*I enabled the computer use tool in the Messages API. The response ended with `stop_reason: "tool_use"` and no screenshot appeared. Claude is trained on this tool, so why didn't Anthropic run it?*

The training covers the schema, not the execution. Anthropic publishes schemas for five client tools and trains Claude on them: memory, bash, text editor, computer use, and browser use. All five run in your application, and Anthropic executes none of their calls.

The response you received is the normal handoff. Read the `tool_use` block, carry out the action in your own environment, and send a follow-up request containing a `tool_result` block whose `tool_use_id` matches the call's `id`. Every call to any of these five tools needs that round trip.